`--values-stdin` is a flag of the Claude Code command `claude plugin configure` (v2.1.285 or later). It reads plugin option values from stdin as a JSON object that maps option keys to single-line strings, then saves them. Any option missing from the object keeps its saved value. With a file `values.json` containing `{"api_url": "https://example.com"}`, this command sets the `api_url` option; substitute your own plugin's id from `claude plugin list`:

```bash
claude plugin configure formatter@my-marketplace --values-stdin < values.json
```